**If my server goes down for a while, how persistently does Anthropic retry Claude Managed Agents webhooks? Can I use them as my record of every session transition?**

Retries are limited, and webhooks alone can't serve as that record. For each endpoint and event, Anthropic makes up to three delivery attempts, with jittered exponential backoff between 5 and 120 seconds. All attempts carry the same `event.id`. A response that triggers auto-disable, such as a `3xx`, is never retried.

Once the last attempt fails, the event is dropped. It isn't queued for later delivery, and nothing tells you it was lost. Claude Managed Agents webhooks (beta) aren't a durable log, so an application that must observe every transition should reconcile by listing or fetching the resource through the API.